Needing constant human guidance and being unable to navigate complex, multi-language codebases were the two weaknesses that most existing AI coding tools showed when the Japanese technology company Rakuten evaluated them. Both problems were solved by one tool, according to Anthropic's customer case study on Rakuten, and that tool was Anthropic's Claude Code.